**Troubleshooting Workload Identity Federation management on the Claude Admin API**

Workload Identity Federation (WIF) lets workloads obtain federated tokens that act as a service account (`svac_...`). A federation issuer (`fdis_...`) registers the OIDC provider, and a federation rule binds the issuer to the account. The entries below cover problems met while managing these resources.

**Requests fail before doing anything.** Check the URL and headers. The base is `https://api.anthropic.com/v1/organizations/`, and no federation or service-account request is complete without both the API version header and an OAuth bearer token scoped to `org:admin`.

**A federated token cannot act in a workspace.** Membership is a precondition: the token's service account has to belong to that workspace first. The implicit membership that all service accounts hold covers the organization's default workspace, and other workspaces require explicit ones. Inspect them with `GET /v1/organizations/service_accounts/{service_account_id}/workspaces`, and add the missing one with `POST` on that path.

**Removing a membership does not work.** `DELETE` needs the workspace in the URL: `/v1/organizations/service_accounts/{service_account_id}/workspaces/{workspace_id}`.

**It is unclear which method updates a resource.** Updates use `POST`. For an issuer, the path is `/v1/organizations/federation_issuers/{issuer_id}`, and for a service account it is `/v1/organizations/service_accounts/{service_account_id}`. `GET` on either path reads the single object.

**An issuer cannot be updated, although method and token are right.** Look at the rules that the issuer backs. An OAuth caller is blocked from updating it if one of those rules has an `oauth_scope` outside `workspace:developer` and `workspace:inference`. The issuer behind an `org:admin` rule is one example.